**One Client, One Meeting: The Session Constraint in the Zoom Meeting SDK**

The Zoom plugin is a partner-built Claude plugin kept in the GitHub repository anthropics/knowledge-work-plugins. It helps with planning, building and debugging Zoom integrations. Its meeting-sdk skill carries a reference page titled "Multiple Meetings and Multiple Instances", stored at `partner-built/zoom-plugin/skills/meeting-sdk/references/multiple-meetings.md`. The page answers what it calls a common forum question: "How do I attend two meeting rooms at the same time?"

The answer begins with a design constraint. According to the reference, in most SDK/client integrations a single Zoom Meeting SDK client instance is designed around one active meeting session at a time. The qualifier is part of the claim: the reference describes most integrations and does not say that the constraint holds for every one of them.

A consequence follows for anyone who needs "two meetings at once". The reference says that this typically takes two separate instances of the Meeting SDK client. It adds that the separation often has to go further than the instance itself, into separate process contexts, separate browser contexts or separate devices.

These two statements carry different strengths. Two instances are what a developer *typically* needs, while separate processes, browser contexts or devices are what a developer *often* needs as well. Read together, they explain the two halves of the page's title: in most integrations, a request for multiple concurrent meetings becomes a question about how to run multiple instances, and where each of those instances will run.